**My user messages are tiny, yet my tool-heavy Claude API agent is filling its context window fast. Where is the space going?**

User text is only one of the things that occupy the window. The system prompt counts, and so do your tool definitions. Every entry in `messages` counts too, including the tool results, images and documents that your agent has collected along the way. The output that Claude generates for the current turn also uses the window, extended thinking included. An agent with short user messages can therefore be consuming most of its space through tool results and attachments. Each response's `usage` field reports what that request consumed.